Delete file stops short of a chat's session in the cloud. If that session holds a copy of the file, the copy survives the call to this Compliance API endpoint (Claude Enterprise only). Deleting the claude.ai chat goes one level further, because it deletes the sessions that were started for the chat. It does not go two levels: sessions that those sessions started are not deleted.